More than 20 GB of data, or more than 5,000,000 files, is too much for an import in Claude Desktop on third-party (3P), and the export dialog can warn about it. There are two ways forward. Covering fewer days brings the size down: the user narrows the range and clicks **Export**. Moving all sessions calls for an administrator's copy of the data instead. The control for narrowing the range, when the dialog offers it, is **Shorten date range**, under the message "This export is over the import limit of 20 GB or 5,000,000 files".